Consider a Terraform configuration on the Claude API that declares workspaces, workspace members and external keys, with no `workspace_id` in its provider block. One key-based credential fits that case under the beta `anthropics/anthropic` provider: the Admin API key. It stops fitting once another of the main organization types appears, such as `anthropic_service_account` or `anthropic_federation_rule`, which it doesn't cover. It also stops fitting if the block adds `workspace_id`, an argument that can't be combined with an Admin API key.